**What exactly should `created_by` look like for my uploads?**

*Looking at a version returned by the Claude Platform Plugins API. I see `created_by`, but I'm unsure what to match it against to prove my script made it.*

Match two things. The field must be an `api_actor`, and it must carry the `api_key_id` of the key that your script uses. The same rule identifies both plugins and versions as yours. To learn the ID, read it on an earlier upload that was made with that key. The match has limits: when several runs share the key, or you don't know the ID, also compare the version's `release_notes` with what you uploaded. If you still can't tell, treat the plugin or version as not yours.